A count of open issues does not stay put: new issues get created, old ones get closed, and some get reassigned. For that reason, a test question such as "How many open issues are currently assigned to the engineering team?" with a recorded answer of 47 makes a weak check of whether an LLM can use an MCP server's tools. It rests on "current state", which is dynamic, rather than on stable data. This is the first example of a poor question in the MCP Server Evaluation Guide, part of the mcp-builder skill in Anthropic's anthropics/skills repository on GitHub.